A developer is adding slow 3D model exports to a furniture design assistant. He wants Claude to keep suggesting finishes while an export runs, and before changing the tool loop he asks whether leaving a call open causes anything extra to be stored.

Async tools on the Claude Messages API handle the open call: the application sends a `tool_result` with `status: "running"` first and the final result later. They are eligible for zero data retention (ZDR), with restrictions that apply to Covered Models. Without a message thread, async tools add no storage of their own. The API reads a call's state only from the conversation, and the application runs the export and tracks which calls are running. The answer changes on a message thread, which isn't ZDR eligible and applies its own retention to the whole conversation.